The CMS Coverage connector in Claude supports pre-service coverage verification. Healthcare providers use it to check Medicare Part B coverage and medical necessity requirements before performing a procedure or prescribing equipment, which helps them avoid claim denials. A sample prompt is "What are the medical necessity criteria for home oxygen therapy in California?" Prior authorization specialists can also use the connector to research coverage criteria and documentation standards for authorization requests. Part A inpatient hospital coverage and Part D formularies are not included.